A developer building an inventory agent for a furniture retailer wants it to answer staff questions while a slow supplier lookup runs. He is writing the project's technical notes and wants an accurate line about data retention.

Async tools in Claude Managed Agents provide the behavior. They are in beta, require the `managed-agents-2026-04-01` header, and are switched on by setting `async_tools` to `{"type": "enabled"}` when the session is created.

For zero data retention (ZDR), the status is not eligible. One exception exists: self-hosted Managed Agents under Legacy ZDR. Outside that case, a session with async tools has no ZDR eligibility. Sessions are stateful resources, and their transcripts persist until the developer deletes them.

His note can read: "Managed Agents async tools: not eligible for ZDR, except self-hosted Managed Agents under Legacy ZDR."